# Review notes on a team's MCP Inspector testing checklist

A teammate drafted this checklist for testing a Model Context Protocol (MCP) server built with the Python MCP SDK. The team uses version 2 of the MCP Inspector, the SDK's browser-based testing tool.

> 1. Open the Tools tab.
> 2. Pick the tool.
> 3. Click Run Tool.
> 4. Confirm that it succeeded.

**On item 1.** The draft skips the connection. In version 2, the Tools tab, like Prompts and Resources, shows up only after the inspector is connected to the server. Once open, it lists all the tools the server offers.

**On item 2.** An input step is missing. Selecting a tool reveals its details and input fields, and those fields should be filled in before running it. For `read_doc_contents`, that means entering a document ID such as `deposition.md` in `doc_id`.

**On item 3.** "Run Tool" is the version 1 label, and version 1 looks different from what the team has. The version 2 button is Execute Tool.

**On item 4.** Success is half of the check. The results should also be compared with the expected output.

The revised checklist for version 2 reads:

> 1. Turn on the switch on the server's card and wait for "Connected".
> 2. Open the Tools tab and select the tool, for example `read_doc_contents`.
> 3. Enter its input, for example `deposition.md`.
> 4. Click Execute Tool.
> 5. Check the results for success and for the expected output.